Henrik manages the office of a landscaping GmbH. He likes thinking aloud in chat, and he worries that a half-formed remark such as "we should bill the Webers soon" might send a real invoice out before he has checked the amount.

The Legistry connector for Claude, which works with the bookkeeping data of German GmbH and UG companies, separates reading from changing. According to its listing in the Claude marketplace, Claude calls read-only tools without asking back. Before every change, Claude asks the user for permission. The listing gives two examples of such changes: issuing an invoice and sending a signature link.

In Henrik's case, a question about which invoices are still open gets answered without a confirmation step, since it only reads data. Issuing the invoice to the Webers is a change, so Claude asks Henrik first.